**Q: Where's the button to connect Claude Desktop's Code tab to my server?**

Look under the prompt box in the Code tab of Claude Desktop. An SSH session, which runs Claude Code on a remote machine you manage, starts like this:

1. Open the environment selector under the prompt box.
2. Select **Add SSH connection**. It may be listed under **Other machines**.
3. Pick a folder on the remote machine.

Before connecting, keep in mind that Claude Code signs in and runs commands on that machine as you. Anthropic intends SSH sessions for machines you trust.